**`SessionStart`, `SessionEnd` and `Setup` matchers in Claude Code**

Each of these three Claude Code hook events filters on its own field when you give the hook a matcher.

- `SessionStart` matches how the session started: `startup`, `resume`, `clear`, `compact` or `fork`.
- `SessionEnd` matches why the session ended: `clear`, `resume`, `logout`, `prompt_input_exit` or `other`.
- `Setup` matches which CLI flag triggered setup: `init` or `maintenance`.

The values `clear` and `resume` appear under both `SessionStart` and `SessionEnd`.